Two build machines in Rafael's lab both run an older Claude Code against Amazon Bedrock and hold the same corporate root certificate. One sends traffic through a configured proxy and the other connects directly. Rafael, a research software engineer, wonders why only the first honors the certificate when looking up models.

The difference was a version limit. Before v2.1.260, Claude Code applied its CA certificate configuration, the settings for which certificate authorities it trusts, to certain AWS requests only when they went through a configured proxy. Those requests were model discovery, token counting, the STS and SSO calls that resolve credentials, and the setup wizard's credential verification and model checks. On a direct connection they trusted only the runtime's default certificate store.

Rafael updates to v2.1.261 or later, since a related gap in the wizard's **Use credentials already in my environment** option lasted until v2.1.261.